With Enterprise Frontier Safeguards (EFS), a Claude Platform beta, the Compliance API turns on and records activity once the terms are accepted, but it doesn't travel along a parent relationship. When the Claude Console organization that has EFS sits under a parent organization, the API doesn't spread up to that parent. It also doesn't spread sideways to the other organizations under the same parent.